# How Anthropic Handles Law Enforcement Requests for Account Records

Anthropic PBC, the company that makes Claude, releases account records only as its Terms of Service and applicable law allow. Both of these govern every disclosure, and Anthropic uses no other basis for handing records over. The company also maintains policies on how it handles requests for user information that come from governments, and it points to those policies for more detail on the subject.

## Who may request records

A channel exists for law enforcement, and it comes with a condition. The person asking must be a law enforcement agent who is authorized to gather evidence in connection with an official investigation. An agent who meets that description may request records from Anthropic, and the way to do so is by email. The condition has two parts that go together: the sender's role as a law enforcement agent, and the authority to collect evidence for an official investigation.

## Supporting documents

Anthropic asks agents to attach to the email any documentation that is relevant to the request. A subpoena and a warrant are two examples of such documents. They are examples only, so other relevant documents should be attached as well.

Being entitled to ask and receiving records are separate matters. An authorized agent may send a request with a subpoena or warrant attached, and any disclosure by Anthropic PBC still takes place solely in accordance with the Terms of Service and applicable law.